**Q: Can't I just `export CLAUDE_CODE_PROCESS_WRAPPER=...` in my shell profile?**

A shell `export` isn't enough. Claude Code's detached background service starts on demand, outlives your shell, and never re-reads shell profiles. Put the variable in the `env` block of a settings file so the service inherits it:

```json
{
  "env": {
    "CLAUDE_CODE_PROCESS_WRAPPER": "/opt/corp/launcher"
  }
}
```

The value is the absolute path of the corporate launcher that Claude Code's own processes should start through. For one machine, add the block to `~/.claude/settings.json`. For every machine in your organization, put it in managed settings. Afterward, restart the background service and open sessions, which read the variable once at startup. It requires v2.1.208 or later and is ignored on Windows.